Inference requests, command-running hooks, unsandboxed shell commands, and Web Fetch in Code sessions are among the traffic that Claude Desktop on third-party (3P) sends to the perimeter firewall with no agent-level host check blocking it. Sandboxed shell commands and Web Fetch in the Claude tab are treated differently: they meet an extra check before the firewall. That check is the agent egress allowlist, configured through `allowedEgressHosts`, and it shouldn't be taken as a limit on everything a device sends.